Debugging a 403 from the Claude API in a job that authenticates with Workload Identity Federation? One possible cause is that the endpoint lies outside what the token was granted. The `scope` field in the `POST /v1/oauth/token` response shows the OAuth scope granted by the matched federation rule, so compare it with the endpoint being called. That value comes from the rule's `oauth_scope`, the setting that determines which endpoints the access token can reach.